`HKLM\SOFTWARE\Policies\ClaudeCode` is the Windows registry key under which a value named `Settings` can hold Claude Code managed settings, the administrator policy for Claude Code. The file `C:\Program Files\ClaudeCode\managed-settings.json` can also hold them. These locations belong to Claude Code and differ from those of Claude Desktop. An administrator checks both for existing settings before adding a key that a guide for Claude Desktop on third-party (3P) calls for.